Organizations with restricted changes can't convert an organization-wide grant in a Claude Tag Bundle into a list of named GitHub repositories, because the conversion counts as adding those repositories. Organizations that can make the change give something up: repositories that Claude's GitHub App reaches later are no longer covered. Covering all reachable repositories in a GitHub organization, now or later, is what an `owner/*` entry such as `acme-labs/*` provides in the beta Claude Tag API (Claude Enterprise only).